The Agent SDK monthly credit, which eligible Claude Pro, Max, Team, and Enterprise users can claim starting June 15, 2026, covers four kinds of usage:

- Claude Agent SDK usage in the user's own Python or TypeScript projects
- The `claude -p` command in Claude Code, which is its non-interactive mode
- The Claude Code GitHub Actions integration
- Third-party apps that authenticate with the user's Claude subscription through the Agent SDK